The selection record of Claude for Manufacturing's supplier-quote-request skill documents a buyer's sourcing decision: who decided, when, which bids were on screen and which suppliers had not responded. It is saved in full and also shown in the reply as a short summary table, with `decided_by` and `decided_at` under those names. `decided_at` is the current time with its zone. When the buyer has given a date that the session clock disagrees with, the buyer's date is used and the time of day is said to be not known.